Whatever precedes a thinking block has to stay intact when that block is returned to the Messages API. If an application rewords a prior user message, swaps a tool, or alters the system prompt, the API's check on the block fails. Testing on Claude Sonnet 5.5 may not reveal the problem, because the request might succeed on that model. On Claude Sonnet 5.6 the default outcome is a rejection with status 400, known as the "bound to a different conversation" error.